The international-expansion skill in Anthropic's employment-legal plugin includes a question about reporting lines among those legal should put to HR/Total Rewards: will the foreign hire's day-to-day manager be local, or remote from HQ? The skill gives a reason for asking. In some jurisdictions the answer affects the employee-representation analysis and the terms of the employment agreement. HR/Total Rewards is the function the skill requires before an offer is made.